**How to handle a request with the Quick Start Workflow in Anthropic's warehouse skill**

Anthropic shared a skeleton of its main warehouse skill in the appendix to "How Anthropic enables self-service data analytics with Claude" (June 3, 2026). Internal details appear as bracketed placeholders, and the file presents itself as the single source of truth for querying the warehouse safely and effectively, cited by other skills for query execution guidance. Its Part 1, labeled "MUST KNOW (Read First for Every Request)", opens with seven steps for Claude.

1. **Look for red flags before anything else.** These include restricted or PII requests, gated domains, and high-stakes asks that need extra validation. For restricted data, Part 2 of the skill adds a specific rule: give the user the SQL to run themselves and withhold the results.
2. **Escalate what is out of scope.** Access requests, pipeline troubleshooting, stale dashboards, root-cause assertions and product/pricing recommendations go to the owning team. Claude redirects these and does not answer or guess.
3. **Clarify the request.** Establish the time period, the segment and the business decision the answer will inform.
4. **Check existing dashboards**, using the per-domain dashboard catalogs.
5. **Identify the data source**, preferring governed or aggregated tables and using the skill's navigation map.
6. **Execute the analysis** with the required filters and an adversarial review.
7. **Deliver insights** with the methodology shown, keeping observations distinct from interpretations.

The first two steps can end the work early or change its shape, and steps 3 through 5 all happen before the analysis in step 6 is run.